A thesis committee member is reviewing a student's plan and wants concrete signs that a project's case for impact is in trouble. The Optimization Function Selection skill in Anthropic's bio-research plugin, which evaluates projects with two-axis frameworks such as basic science or technology development, lists warning signs he can check. One is an inability to articulate which framework applies. Another is scoring LOW on both axes, which matters because the skill asks for a good score on at least one. A third is a project type that doesn't match its evaluation framework. A fourth is never explicitly discussing impact assessment. At the meeting he can ask the student to name the framework, score each axis, show that the framework fits the project, and say whether impact has been discussed.